**I've used the advisor tool on the Messages API. Where do I set up caching for the advisor in Managed Agents?**

You don't set it anywhere. Claude Managed Agents (beta) handles prompt caching on the advisor's side automatically, so no option needs to be switched on. The advisor, a model that the session's primary thread consults for guidance, is configured differently here than the server tool on the Messages API. An enabled `advisor` setting in the agent's `multiagent` block has exactly two fields, `type` and `model`, and there is no `caching` field to add:

```json
{"type": "enabled", "model": "claude-opus-5-6"}
```

That object is the complete advisor configuration.